Background commands and unsaved memory store changes are two kinds of work that do not reach the next sandbox after the 1-hour limit in self-hosted Claude Managed Agents. The limit stops a Kubernetes or Docker Compose sandbox after about 1 hour, even during a turn. The sandbox that continues the turn does not restart commands that were running in the background, and any changes to memory stores that the old sandbox had not yet saved are lost.